**Planning session-level dashboards on Google managed Claude**

*I've sketched a dashboard that groups spans by `anthropic.session.id` for Managed Agents. We deploy on Claude Models on Google Cloud (Google managed). Anything I should know before building it?*

Check the platform first, because that dashboard depends on Managed Agents tracing, which isn't listed for your offering. On Claude Models on Google Cloud (Google managed), OpenTelemetry tracing is available for the Messages API, on all models, and the Messages API is the sole API listed there. A dashboard over Messages API requests fits this platform. For Managed Agents sessions, OpenTelemetry support is listed on Claude Models on Google Cloud (Anthropic managed), the Claude API, and Claude Platform on AWS.